One plugin at a podcast network has a `check` command for audio levels and another `check` command for show notes. The developer wonders whether both can ship without renaming, since they live in `commands/audio/` and `commands/notes/`.

The Claude Enterprise Plugins API refuses an upload in which two commands share a name, and it applies the same rule to two agents. Subfolders matter here: a command under a subfolder of `commands/`, or an agent under a subfolder of `agents/`, has that subfolder in its name. The two `check` commands therefore differ.

There is an exception to watch. When the manifest, `.claude-plugin/plugin.json`, names a file or a subfolder directly, the subfolder is not part of the name. Listing both `check` files that way would leave two identical names, and the upload would return `400`. In that layout, one command needs a new name.